A high school statistics teacher wants her class to work with real health figures, and a student asks whether they will be looking at individual patients' records. The data she plans to use comes from PopHIVE, a plugin for Claude that provides US public health surveillance data from the Yale School of Public Health. Its listing in the Claude marketplace answers the student in one sentence: "All data is public, aggregate, and de-identified." Aggregate means the figures are combined totals or rates for groups, and de-identified means that identifying details have been removed. The statement covers all of PopHIVE's data, whether the class studies obesity prevalence, heat illness or measles activity.